**I was under the impression that Rust has no Anthropic SDK and I'd have to write the HTTP calls myself. Still true?**

There is an Anthropic Rust SDK for the Claude API, published as the `anthropic` crate. The quickstart creates a Cargo project, adds that crate, and also adds Tokio, the async runtime that the example program uses:

```bash
cargo new claude-quickstart && cd claude-quickstart
cargo add anthropic
cargo add tokio --features macros,rt-multi-thread
```

Two Tokio features are enabled there, `macros` and `rt-multi-thread`. Your code replaces the contents of `src/main.rs`, where `main` is an async function marked `#[tokio::main]`. Once you have set `ANTHROPIC_API_KEY` or signed in with the `ant` CLI, start the program with `cargo run`.